It is Wednesday afternoon, and an employment counsel at a hotel chain needs an update from one law firm on one dispute. She doesn't want to wait until next week or sort through a dozen other drafts.

The `/oc-status` skill, in the litigation-legal plugin of Anthropic's claude-for-legal repository, is designed for a weekly rhythm but can also be run ad hoc at any time:

```
/oc-status
```

To draft a status request to outside counsel for a single matter, she adds the `--slug` flag, replacing `foo` with the matter's slug, the short name of its folder under `matters/`:

```
/oc-status --slug=foo
```

The skill then drafts for that one matter only. The run summary records `--slug` as the reason for inclusion, and the result is still a draft that she reviews and sends herself.